`SUBAGENT_REQUIRES` is a Python dict in Anthropic's Agent SDK workshop (anthropics/agent-sdk-workshop) that maps a sub-agent's name to a list of the tool categories it needs in order to be useful. Declaring dependencies there is optional. A sub-agent without tool dependencies, such as the translator example, gets an empty list:

```python
SUBAGENT_REQUIRES: dict[str, list[str]] = {
    ...
    "translator": [],  # no tool deps — works from prompt alone
}
```